A person who wants Claude to work with a service such as AllTrails from a phone can do so, because Claude for iOS/Android supports connected apps, meaning apps linked to Claude so that it can use them on the person's behalf. The same feature is offered on Claude and on Claude Desktop. The caveat for phone users concerns setup: the ability to install an app on mobile is in beta at present.